**My agent said it saved a report and updated its memory. Can I confirm that in the Console without code?**

Use the **Resources** tab. Open the session in the Claude Managed Agents session viewer (Console sidebar, **Managed Agents**, **Sessions**; Developers and Admins only), toggle the Inspector side panel with `d`, and select **Resources**. It shows:

- mounted files
- repos
- memory stores, with the memory changes made in that session
- files in `/mnt/session/outputs`
- skills under `/workspace/skills`

For your case, look for the report among the `/mnt/session/outputs` files, and check the per-session memory changes listed for the memory store to see what the agent altered.